Fetching the tool listing anew for each Claude API request lets the set of tools drift: a revoked permission removes one, a slow MCP server or plugin adds another, a disconnected provider takes its tools away. Any such addition or removal after request one fails the preserved-thinking prefix check, the test that earlier context is unchanged when `thinking` blocks are replayed. Declaring every tool at the outset is the basic fix. The `prefix_diff.py` script prints `tools: X added` or `removed`, and the pattern is `tool_set_changed` (kind `tools_changed`).